A negotiated discount doesn't always affect how quickly an organization approaches its Claude Tag spend limit. For most organizations, discounted usage is what counts from January 1, 2027 (UTC) onward, while list price is what counts before then. An invoice reflects the discount even when limits are measured at list price. To tell whether list price is the basis, look at the usage page: it is when the page says it shows "list-price spend."